**Cutover from Claude Team to sales-assisted Enterprise**

Cutover is the point at which a Claude Team organization is switched to a sales-assisted Enterprise plan, meaning a plan arranged through the Anthropic sales team. It brings a brief disruption: users can't access Claude while provisioning is in progress. When the migration is complete, all users should log out and log back in, and that includes admins as well as standard users. Doing so refreshes the session and clears any cached legacy settings.